# How to Build and Submit a Message Batch in Rust (Claude API)

These steps create a two-request batch for `claude-opus-5-6` with the Claude API Rust SDK.

**1. Import the types.** The batch types live in `anthropic::types::messages::batches`. `StopReason`, which you will want when reading the answers, lives one level up in `anthropic::types::messages`.

```rust
use anthropic::types::messages::StopReason;
use anthropic::types::messages::batches::{
    BatchCreateRequest, BatchCreateRequestParams, MessageBatchProcessingStatus, MessageBatchResult,
};
```

**2. Describe each message.** Use `BatchCreateRequestParams` for the model, messages and token limit. A batch entry takes this type and not `MessageCreateParams`.

**3. Label each entry.** Wrap the params in a `BatchCreateRequest` and give it a `custom_id`, a string of your choosing that comes back with the result. Steps 2 and 3 fit in a single closure:

```rust
let requests = [("request-1", "Summarize Hamlet"), ("request-2", "Summarize Macbeth")].map(|(id, prompt)| {
    let params = BatchCreateRequestParams::builder()
        .model("claude-opus-5-6")
        .messages([MessageParam::user(prompt)])
        .max_tokens(16000)
        .build();
    BatchCreateRequest::builder().custom_id(id).params(params).build()
});
```

**4. Submit the collection.** Get the batches handle from your client and call `create`, which returns the new batch.

```rust
let batches = client.messages().batches();
let mut batch = batches.create(requests).await?;
println!("Created {}", batch.id);
```

**5. Save the ID.** Write `batch.id` somewhere you can read it later. The Message Batches API can take up to 24 hours to finish a batch, and this ID is the argument for `retrieve`, `results` and `cancel`.